**Q: Substrate Claim Status plugin for Claude: how many tools, and what are they called?**

It provides two tools. The Claude marketplace listing for Substrate Claim Status names them as follows:

- `claim_status`
- `claim_status_get`

The names are easy to confuse because the second is the first with `_get` appended, so copy them exactly when you refer to either one. Both belong to a plugin whose stated job is checking healthcare claim status without leaving Claude, with results returned for authorized revenue-cycle teams. A Substrate account is required to use the plugin.